**Would compaction or pruning help a small batch agent, or are they only worth it on marathon sessions?**

On a short job, neither made a meaningful difference. Anthropic measured a 20-issue triage agent on Claude Sonnet 5 (August 19, 2026, three runs per setting) with prompt caching and input trimming on, costing $0.42 USD a run with no added lever. Compaction was set to trigger at 50,000 input tokens. It fired once, near the end of each run, and cost 7% less, which falls under the 10% threshold that Anthropic counts as no change. The prune rewrites search results longer than 2,000 characters, and no result on this job was that long, so it rewrote nothing. On the long variant of the job, compaction cost 32% less and the prune 39% less.